**Three proxy lines in `main.log` (Claude Desktop on 3P)**

These lines in `main.log`, in the logs directory of Claude Desktop on 3P (third-party inference), explain how the app handled the operating system's proxy answer:

* `Keeping system proxy`: the app reused the last proxy, because the OS answer was direct, SOCKS, or missing.
* A line that contains `handing out no proxy`: no proxy was handed to a local Code session.
* `Skipping SOCKS proxy entry`: the OS answered with a SOCKS proxy.